"Without sounding like a bot," in one wording or another, is the condition small business owners repeat most often about outreach copy, according to Anthropic's instructions for writing it. The argument runs this way: an owner will refuse to send an embarrassing email, which makes good structure useless if the text seems machine-generated. For that reason the outreach-composer skill, part of the Small Business plugin, states that "Voice fidelity is the product here, not a finishing touch."